**Q: Does when or how I originally sent a message matter for reading it after it's flagged? We're on AWS and Google Cloud.**

Both matter. On Claude Platform on AWS and Claude Models on Google Cloud (Anthropic managed), a Safety Cases API message read (a request to read a flagged message) can return a lasting 404 if you sent the message:

- with a user profile,
- before the workspace started using its safety data bucket, or
- before message reads became available on your platform.

These are possible causes among others, including an expired message or one with no stored copy. Since a 404 can be temporary, first check the limits on message reads and retry later, then investigate another way if it persists.